Keeping the SDK secret out of client-side code is a firm rule for Zoom Cobrowse integrations: the secret must never be exposed on the client. A server holds the SDK key and SDK secret and uses the pair to produce the Cobrowse JWTs (authentication tokens). This instruction comes from `jwt-authentication.md`, a concept file in the cobrowse-sdk skill of the partner-built Zoom plugin for Claude, kept in the anthropics/knowledge-work-plugins repository on GitHub.